**Monitoring customer approval for Enterprise Frontier Safeguards**

A platform that offers Enterprise Frontier Safeguards (EFS) to its own customers cannot treat Anthropic's approval of a customer as permanent. Anthropic can withdraw that approval, and it can then refuse the customer's requests in a workspace that has EFS turned on. A platform that does nothing after onboarding learns about the withdrawal only when requests start failing. Regular status checks reveal the change earlier.

The status lives on the customer's user profile. On a schedule, the platform retrieves each customer's profile and reads the `programs.efs` field, which the C# and Go SDKs call `Programs.Efs`. Webhook events about status changes can prompt an earlier look, but some changes produce no event, so the scheduled retrieval stays in place even when events are flowing.

Two readings matter most. When `programs.efs.status` (`Programs.Efs.Status` in C# and Go) is `rejected`, the platform moves that customer's traffic off EFS. When a feature that the platform depends on reads `inactive`, the platform first asks whether it removed the customer's eligibility mark itself. If it did not remove the mark, the next step is a question to its Anthropic account team.

One group of customers is handled differently. A customer who receives zero data retention (ZDR) instead of EFS is covered by the rules for stopping ZDR, and those rules replace both responses above: the one for a `rejected` status and the one for an `inactive` feature.